**How do I pair each grading end event with its start so I can time it?** Experienced with event streams, new to Claude Managed Agents outcomes.

Join on `outcome_evaluation_start_id`. In Managed Agents (beta), each `span.outcome_evaluation_end` event uses that field to name the `id` of its `span.outcome_evaluation_start` event, and `outcome_id` ties it to the outcome, the goal being graded against your rubric. Both events carry a `processed_at` timestamp to compare.

Handle one exception: when the session is interrupted before any `outcome_evaluation_start` fired, `outcome_evaluation_start_id` is an empty string, and there is no start event to match.

For token tracking, the end event also has a `usage` object:

```json
{
  "input_tokens": 2400,
  "output_tokens": 350,
  "cache_creation_input_tokens": 0,
  "cache_read_input_tokens": 1800
}
```